**Checklist for memory in a per-session container image**

Getting an agent's memory edits out of a short-lived self-hosted Claude Managed Agents (beta) container depends on the SDK worker's upload before exit, so no host bind mount is involved and the thrown-away sandbox needs no cleanup. Ending the container ahead of time calls for a signal such as SIGTERM that the entrypoint treats as cancellation, since a killed worker never performs the upload. On the filesystem side, the image has to provide a writable `/mnt/memory`.